Closing the loop between a change to an application and behavior that has been verified is the role that the mabl plugin listing on claude.com assigns to mabl. The listing calls the product a "test automation harness," and it uses that phrase while introducing the plugin as mabl's MCP server in the Claude marketplace.